Once a Claude Managed Agents session is gone, one of the two copies of a mounted file is gone too and the other remains. The copy that the platform made at session creation goes away through garbage collection along with the session. The file you uploaded yourself persists, and removing it is an explicit action that uses the ID from the upload response, not the ID on the session's resource. In the TypeScript SDK, with `uploaded` as that response, the call is `files.delete(uploaded.id)`.